**What to run on each machine when self-hosting through Google Cloud**

Two machines take part in a Claude Managed Agents (beta) self-hosted sandbox on Claude Models on Google Cloud (Anthropic managed). The worker host runs a worker that you wrote, started with the environment ID. That replaces three Claude API setup steps: generating an environment key, installing the CLI on that host, and launching the prebuilt worker. Your own machine keeps its usual requirement, which is the SDK or the `ant` CLI.